`unpaid-intern` is a component included in the Unpaid Intern plugin on the Claude marketplace. The listing says it runs a portable second brain for knowledge work. That consists of a plain-file workspace for projects, decisions, follow-ups and meeting notes, plus live reads of tools such as mail, chat, calendar and tracker. The live reads are optional.